**Q: For an MCP server's tool configuration in the Claude beta Messages API, I assumed I must always pass the list of allowed tools. True?**

No. The object is `BetaRequestMCPServerToolConfiguration`, and neither of its two fields is required. `allowed_tools` is an optional array of strings, and `enabled` is an optional boolean. Both are also nullable, so each may be omitted or set to `null`. A configuration that sets both fields has this shape, with placeholder tool names:

```json
{
  "allowed_tools": ["first_tool", "second_tool"],
  "enabled": true
}
```

You could equally send only `enabled`, only `allowed_tools`, or `null` for either one, and the object would still match the type defined in the beta Messages reference.